# Configuration Review: Omit Resource Parameter on a Claude Desktop Managed MCP Server

An administrator saw Microsoft Entra error `AADSTS9010010` when signing in to a managed MCP server from Claude Desktop and proposed these values in the Enterprise Admin Console:

```text
OAuth:                    Bring your own client
Client ID:                <client-id>
Tenant ID:                <tenant-id>
Scope:                    openid offline_access
Omit resource parameter:  On
```

**The switch is justified.** It should be **On** only if the identity provider rejects the OAuth `resource` parameter, and this error is such a rejection. Claude Desktop stops sending `resource` for this server.

**The scope blocks loading.** With the setting **On**, **Scope** needs at least one scope besides `openid`, `profile`, `email`, `address`, `phone` and `offline_access`. As written, the server wouldn't appear in Claude Desktop, and `main.log` would record `managedMcpServers entry "<name>" dropped` with the reason. The other requirements are met: **Client ID** is present, and **Tenant ID** is one of three accepted options, along with a single **Authorization server** entry, or **Authorization URL** and **Token URL** with **Authorization server** empty.

**A bare scope name is the wrong repair.** Entra ID reads a scope without an Application ID URI prefix as a Microsoft Graph scope. Without `resource`, **Scope** alone names the token's API, and Claude Desktop doesn't verify that the scope belongs to this server, so a Microsoft Graph token could be sent to it.

**Requested change.** Open the app registration that represents the server's API, take the Application ID URI under **Expose an API**, and append a slash and the scope name:

```text
Scope:  api://<api-app-id>/<scope-name> offline_access
```